A logistics company runs services written by four teams: one works in Python, one in Node, one in .NET and one in Go. The lead architect wants every team to be able to call the same speech-to-text provider from its own stack, and she is considering Deepgram.

The Deepgram README in the Claude Cookbooks (`anthropics/claude-cookbooks`, folder `third_party/Deepgram`) lists a Deepgram SDK, or software development kit, for each of those four languages or platforms. All four repositories belong to the `deepgram` organization on GitHub:

```
Python  https://github.com/deepgram/deepgram-python-sdk
Node    https://github.com/deepgram/deepgram-node-sdk
.NET    https://github.com/deepgram/deepgram-dotnet-sdk
Go      https://github.com/deepgram/deepgram-go-sdk
```

The architect can send each team the link that matches its stack. The README names these SDKs among its favorite resources for getting started with Deepgram.